Concrete pours depend on dry days, so a contractor's site planner lets `claude-opus-5-6` request current conditions. After running the lookup, the developer's code appends an ordinary chat line, "Lookup says: 72°F and sunny", with nothing tying it to the request that Claude made.

The Claude Messages API has a dedicated block for a tool's answer. A `tool_result` block is written with `"type": "tool_result"`, a `tool_use_id`, and `content` holding the tool's output. The `tool_use_id` is copied from the `id` of the `tool_use` block being answered, the block in which Claude asked for the tool. Given this request from Claude:

```json
{"type": "tool_use", "id": "toolu_abc123", "name": "get_weather", "input": {"location": "Paris"}}
```

the raw HTTP follow-up adds a message with `"role": "user"`:

```json
{"role": "user", "content": [
  {"type": "tool_result", "tool_use_id": "toolu_abc123", "content": "72°F and sunny"}
]}
```

The value `toolu_abc123` appears in both blocks, which links the output to its call.